Removing a history edit can keep thinking blocks valid on a preserved-thinking model like Claude Mythos 5.2 and also change how the application behaves. A team with no eval can check both effects cheaply. Freeze 20-30 real conversations from captured Claude API traffic. Judge each by whatever costs least, whether that is a diff against golden outputs, a brief rubric or an automated checker. Replay one configuration at a time, showing pass rate next to the fraction of conversations that lost reasoning. Together these steps are the minimal eval recipe for behavior-affecting fixes.